This Python line looks harmless, but it gives each Claude API request a different system prompt:

```python
system = f"Current time: {datetime.now()}\n" + instructions
```

Prompt caching needs a repeated prefix, so nothing after the timestamp can be reused. `time.time()` or `Date.now()` in the system prompt has the same effect, and so does a `uuid4()` value, a `crypto.randomUUID()` value or a request ID placed early in the content. Reviewers search prefix-building code for these names because they are silent invalidators, patterns that defeat the cache with no error.